**Waiting for late transactions in a TRES rollup**

Transactions can arrive late, and a TRES Finance rollup rule can be told to wait for them. The wait is expressed as a count of days, with 0 used when nothing is specified. A rule that should allow one day for late arrivals includes this line in its `rule` object:

```json
"bufferInDays": 1
```

The tres-rollup-rules skill in the TRES Finance plugin for Claude Code documents this setting as the optional RollupRule field `bufferInDays`.